**Q: So I turned on `eager_input_streaming` for Claude Haiku 4.5 on Amazon Bedrock, and the request came back as a 400. I was sure every Bedrock model took that field. What did I break?**

Possibly nothing. Fine-grained tool streaming is generally available on every Claude platform, meaning the Claude API, Claude Platform on AWS, Amazon Bedrock, Google Cloud Vertex AI and Microsoft Foundry. On Bedrock, `eager_input_streaming` is listed for all models, so your expectation was reasonable. Older Bedrock deployments have nonetheless returned a 400 on that field: Claude Opus 4.5 and 4.6, Claude Sonnet 4.0 and 4.5, and Claude Haiku 4.5. Your model is in that group, which makes the field the first suspect. Send the request again without it to confirm.